At a hotel, the lobby kiosk connects guests to a remote concierge. The developer who wrote it gets a report that the concierge's picture locks up on a single frame and stops moving.

The kiosk runs a C++ program on the Zoom Video SDK for Windows. In the partner-built Zoom plugin for Claude (anthropics/knowledge-work-plugins), the video-sdk/windows skill attributes video freezes to not processing Windows messages. Its solution is to add a message pump to the main loop, meaning code that keeps retrieving and dispatching Windows messages while the program runs.

The skill treats the message loop as critical for another symptom too. It says callbacks that do not fire point to a missing Windows message loop, which it puts at "99% of issues". The developer can follow the skill's guide `troubleshooting/windows-message-loop.md` when changing the kiosk's main loop.